**I have admin access to our Claude Platform organization, so I can just start adding an encryption key through the Admin API, right?**

Admin access alone isn't enough. Three organization-level conditions must hold before you add a customer-managed encryption key (CMEK) with the Admin API on Claude Platform:

- CMEK is turned on for your organization.
- The Compliance API is on.
- Anthropic has approved your organization for Access Transparency.

The third one is Anthropic's decision, so confirm that the approval has come through before you plan to run the create, validate, and attach calls. These conditions are separate from your credential, which must be an access token with the `org:admin` scope.